Prof. Joseph Feller (University College Cork) and Prof. Rick Dakan (Ringling College of Art and Design) are the developers of the AI Fluency Framework. Their framework is credited as the basis of a course in which pK–12 educators prepare to facilitate AI fluency learning for peers, which Claude Academy lists as AI Fluency for pK-12 Train the Trainer.